**Q: I always thought context blowup was an agent problem caused by giant tool outputs. Should an ordinary chat app built on Claude worry about it?**

It should. In a user-driven chat application without tools, the back-and-forth itself grows the history: a question, a detailed answer, a request for clarification, more detail, repeated dozens or hundreds of times. The Claude Cookbook of November 24, 2025 pointed out that without compaction, by turn 50 every API call sends all 50 exchanges. Context compaction, meaning replacing the history with a summary, addresses this. The Anthropic Python SDK's `compaction_control` parameter works with `tool_runner` for tool-using agents, so a tool-free chat loop implements the pattern by hand. For Opus 4.6, server-side compaction is recommended and manages context automatically.